# Elicitation in the Model Context Protocol

A server in the Model Context Protocol (MCP) sometimes lacks a piece of information that only the user can supply. Elicitation is the standardized mechanism for asking. The server sends its question through the client, so it can gather what it needs dynamically while the client stays in control of user interactions and data sharing. These requests happen nested inside other MCP server features, which is what makes interactive workflows possible.

In the 2026-07-28 specification, a server that is processing a client request MAY respond with an `InputRequiredResult` that carries an `elicitation/create` request. That request uses one of two modes:

| Mode | Value | Channel | What the client sees |
| - | - | - | - |
| Form | `"form"` | In-band structured data collection, with optional schema validation | The data is exposed to the client |
| URL | `"url"` | Out-of-band interaction by navigating to an external URL | Only the URL itself; other data is not exposed |

The protocol does not prescribe an interface, and an implementation may present elicitation in whatever pattern suits it. Several obligations bind every client regardless of design. The UI MUST make clear which server is asking. The client MUST respect user privacy and give clear options to decline and to cancel. For form mode, the user MUST be able to review and modify answers before they are sent. For URL mode, the client MUST clearly show the target domain or host and obtain the user's consent before navigating there.